**Editor's corrections to a draft tutorial on Claude thinking**

A draft tutorial about thinking on the Claude API contained four errors. Each sentence is quoted with its replacement.

> "Open the thinking block to read Claude's thoughts word for word."

The block holds a summary. A different model writes it from Claude's full thinking and preserves the key ideas. Tell readers that the raw thinking is rarely needed, and that anyone who does need it should write to Anthropic sales at sales@anthropic.com.

> "Set `display` to `"omitted"` to make responses cheaper and faster."

Cut "cheaper," and limit "faster" to streaming. The `display` value controls how much reasoning the developer sees. With `"omitted"`, the API puts no thinking text in front of a streamed answer, which lets the answer begin sooner. The price stays the same, because the full thinking is still charged.

> "Choose an effort level such as `high` or `adaptive`."

Only the first of those is an effort level, while `adaptive` names a thinking type. Add a sentence that separates the two ideas: thinking is what Claude does before answering, and effort fixes how many tokens go into the response as a whole, including how often and how deeply Claude thinks.

> "If Claude doesn't know your product's warranty terms, thinking lets it work them out."

Remove the claim. Thinking brings in no facts that Claude is missing, so unknown warranty terms remain unknown however long it reasons. A better example would give Claude the terms and ask whether a specific repair is covered, which is a problem with steps to follow.